**Q: Our gateway serves a model with a 1M context window. Do I need to write an `inferenceModels` entry before the 1M option shows up in Claude Desktop's model picker?**

No entry is required if the gateway reports the capability. For third-party (3P) deployments, Claude Desktop v1.24012.0 (2026-07-21) added the 1M context option in the model picker for gateway-discovered models, meaning models the app learns about from your gateway.

The condition is that the model reports the capability in `/v1/models`. When it does, the picker offers the 1M context option without an `inferenceModels` entry. If the option is missing, check what your gateway reports for that model in `/v1/models`.